A dental-supply wholesaler runs its storefront in PHP and its warehouse backend in Java. Both teams are adding an ordering agent, working from a colleague's Python example full of underscores, and they can't find fields with those spellings.

The Java and PHP SDKs for Claude Managed Agents (beta) spell these fields in camelCase. Python's `default_config.permission_policy`, which sets when a toolset's tools may run, becomes `defaultConfig.permissionPolicy`. The array that declares MCP servers, `mcp_servers`, becomes `mcpServers`. The link from an `mcp_toolset` entry to its server, `mcp_server_name`, becomes `mcpServerName`.

The rules stay the same in both languages: `mcpServerName` must match the `name` of a server in `mcpServers`, and a policy in `defaultConfig.permissionPolicy` on that entry also covers tools that the MCP server adds later.